A device management specialist at a retailer told Claude Desktop exactly which secure shell program to use, through his device management tool. A colleague then brought up a bootstrap server, which returns settings to devices, and the choice stopped taking effect.

The setting is `sshClientPath` (Claude Desktop 1.46388.1 or later), the absolute path of the `ssh` program for SSH remote sessions. It must be set everywhere settings are managed. A bootstrap server or the Enterprise Admin Console that leaves the key out cancels the value from device management, which matches what he sees. The fix is to add `sshClientPath` to the bootstrap server's response, and to the Enterprise Admin Console if the company manages settings there too. The retailer runs both Macs and Windows PCs, so the bootstrap server should return each platform's path only to devices of that platform.